A code-review agent begins with read-only tools and gains a file-editing tool once a human approves its plan. Its developer swaps the tool list in the middle of a run of the Claude SDK's beta tool runner. In releases with the message thread helper (Python `anthropic` 2.2.0, TypeScript `@anthropic-ai/sdk` 1.2.0, or later), that runner uses a message thread by default on platforms that support threads. This beta Messages API feature stores the conversation server-side, and on a thread `system` and `tools` can't change between turns. One fix is to create a new runner, and with it a new thread, for the change. The other is to turn the thread off when creating the runner:

```python
tool_runner(..., thread=False)
```

```typescript
toolRunner({ ..., thread: false })
```

If the conversation carries over on a model such as Claude Opus 5.6, earlier `thinking` and `redacted_thinking` blocks should be left out to avoid a 400.